Half of the Claude API's 14 models for the beta browser and computer use SDK toolsets (Python and TypeScript) drop away under one hosting option. What remains is Claude Haiku 5.5, the Sonnet versions 5.6, 5.5 and 5, and the Opus versions 5.5, 5 and 4.8. Claude Opus 5.6 and every Fable and Mythos model are absent. That seven-model set belongs to Microsoft Foundry (hosted on Azure), whereas Microsoft Foundry (hosted on Anthropic) keeps all 14.